**Decision guide: what to do after the merger of Claude Cowork and chat**

Anthropic's September 16, 2026 merger of Claude Cowork and chat asked little of existing users. The right step depends on how a person had been using Claude.

**If you mostly use chat,** Anthropic said you do not have to do anything different. Its suggestion for a first larger handoff was the next report or deck you would normally build yourself.

**If you have been working in Claude Cowork,** open the app and pick up where you stopped. Your chats, projects, artifacts, connectors, and skills remain where you left them.

**If you use Claude Design on its own,** carry on. Design began working inside conversations in September 2026, but the standalone product kept working as it had before.

**If you are looking for a switch to enable the merged experience,** there was none for the first plans. Anthropic began with Pro, Max, and Ultra, for new and existing users alike, and spread the rollout over the following weeks across the Claude app on web, desktop, and mobile.

**If you are unsure whether a task belongs in Cowork, Design, or chat,** that is the choice the merger was meant to remove. Anthropic explained that it had built Cowork for bigger work and Design for visual work as separate places. Users told the company that choosing between them was the frustrating part, and what they had begun in one did not carry over to the other.